**Q: Something my agent started is still running in the background. How do I kill that one job, and how will I know it ended?**

In the Python Agent SDK (`claude-agent-sdk`), a `ClaudeSDKClient` (the class that keeps a conversation session open) offers `stop_task()`. Pass it the ID of the running background task as a string:

```python
async def stop_task(self, task_id: str) -> None
```

You call it as `await client.stop_task(task_id)`. The method returns `None`, so look to the message stream for the outcome: after the call, a `TaskNotificationMessage` whose status is `"stopped"` shows up among the messages. Keep reading the client's messages and watch for that notification.